**Q: I was poking around the Zoom plugin for Claude and saw a file called the Rivet Reference Map. What is it for?**

The Rivet Reference Map is a reference file of the rivet-sdk skill in the partner-built Zoom plugin, a Claude plugin for planning, building and debugging Zoom integrations. It is kept in the GitHub repository anthropics/knowledge-work-plugins, at `partner-built/zoom-plugin/skills/rivet-sdk/references/rivet-reference-map.md`.

Its subject is Rivet, Zoom's JavaScript package published as `@zoom/rivet`. The file collects four kinds of information about that package: where the canonical documentation is, which modules the package has, the key API shapes for subscribing to events and calling endpoints, and the GitHub repositories, samples included, to use for validation.